Interleaved thinking and zero data retention (ZDR) are compatible on Claude Platform, with one qualification. The feature, in which Claude thinks between tool calls and can reason about each result before acting, is eligible for ZDR. The qualification concerns the models designated as Covered Models, to which restrictions apply.